About 30 words, spoken at a natural 2 words per second, is what one Seedance 2.0 segment holds, with durations limited to whole seconds between 4 and 15. An agent therefore counts the script's words and cuts it where sentences or beats end, adding no padding. A shorter last segment is allowed, such as 8 seconds for a punchy call to action. These rules make up the segment-planning step of the UGC video pipeline in the QuickDesign skill.